**Can I switch off `claude agents` and background agents entirely?**

*I only use Claude Code in the foreground. Is there one switch that removes the whole background agent system?*

Yes. Set the environment variable `CLAUDE_CODE_DISABLE_AGENT_VIEW` to `1`. That turns off Claude Code's background agents and agent view, which covers the `claude agents` command, the `--bg` flag, the `/background` command, and the on-demand supervisor.

On macOS, Linux, or WSL, export it before launching:

```bash
export CLAUDE_CODE_DISABLE_AGENT_VIEW=1
claude
```

A variable set in the shell lasts for that terminal session. If you prefer a settings key to an environment variable, the `disableAgentView` setting is equivalent.